**Q: I'm mocking the HTTP layer for my Rust tests. For streaming a Managed Agents thread I stubbed `/v1/sessions/{session_id}/threads/{thread_id}/events/stream`, copying the session pattern. Is that the URL the SDK hits?**

That stub has an extra `/events` segment. In the Anthropic Rust SDK, the beta method `client.beta().sessions().threads().events().stream(EventStreamParams)` calls this endpoint:

```
GET /v1/sessions/{session_id}/threads/{thread_id}/stream
```

The path ends in `/stream` directly after the thread ID, even though the method sits on the `events()` accessor. The `/events/stream` ending belongs to the session-level method `client.beta().sessions().events().stream(EventStreamParams)`, which calls `GET /v1/sessions/{session_id}/events/stream`. Awaiting the thread-level call returns `EventStream<BetaManagedAgentsStreamSessionThreadEvents>`.